Priya, a backend engineer at a logistics company, runs Claude Code on her laptop and keeps pasting its results into Slack so her teammates can follow along. She wants the work to happen where the team already talks, without depending on her computer.

Claude Tag, Anthropic's hosted Slack app, fits this need because it runs the same engine as Claude Code. Priya tags `@Claude` in Slack with a task, and a session starts in a sandbox that her organization configures. The session does not run on her laptop. The sandbox is the same infrastructure that runs Claude Code on the web. One consequence matters for terminal users like Priya: because the session runs in the sandbox and can't read her machine, the Claude Code settings on her laptop don't reach it.